A ticketing startup summarizes event reviews with Claude and expects traffic beyond what it is currently allowed during festival season. The lead developer wants to ask for more headroom and doesn't know where the request goes.

On Claude Platform on AWS, the Claude Console has a form for requesting higher rate limits or a higher usage tier:

1. Sign in to the Claude Console with the Admin role.
2. Open `platform.claude.com/spending/rate-limits` and click **Request higher limits** at the top right.
3. Complete every field.
4. Click **Send request**.

Anthropic support reviews the request and answers at the contact email address entered in the form. An organization can send one request every 24 hours, so a developer who forgets a model has to wait out that period before submitting the form again.